**My notes say to test a Zoom integration as host, participant and admin before launch. Is that what the Zoom plugin's checklist actually asks for, and does it name any failure cases?**

Your notes are correct. The pre-launch checklist in the testing guide of the Zoom plugin, a partner-built Claude plugin in Anthropic's knowledge-work-plugins repository, includes the item "Test with multiple user types (host, participant, admin)". Those three are the roles it names. It also names two failure cases, in the item "Test error scenarios (invalid tokens, network failures)". So besides running the integration as each of the three kinds of user, you should see how it behaves when a token is invalid and when the network fails. Both items belong to the list headed "Before Going Live".